**Q: My app built on the Python Agent SDK runs shell commands in the background, and I'd love to print "finished in 4.2s" next to each one. Do I have to time them myself?**

Not if you run Claude Code v2.1.334 or later. When the command ends, the SDK delivers a `TaskNotificationMessage`, and the CLI puts the run time in milliseconds in that message's `data` dict under the key `duration_ms`.

```python
if isinstance(message, TaskNotificationMessage):
    ms = message.data.get("duration_ms")
    if ms is not None:
        print(f"ran for {ms / 1000:.1f}s")
```

Keep the `None` check. The CLI leaves the key out for any command it couldn't time, for instance a command that failed to start, so `message.data.get("duration_ms")` returns `None` in those cases.